**Workflow or agent: the deciding factor**

The choice between a workflow and an agent, when building an application with Claude, comes down to how well the developer understands the task. A workflow, meaning a predetermined series of calls to Claude, fits a task whose exact steps the developer can picture. An agent, meaning Claude with a goal and a set of tools, fits cases where the developer is unsure what task or task parameters Claude will receive.